The Meeting SDK Signature Playbook, part of the partner-built Zoom plugin for Claude in anthropics/knowledge-work-plugins, makes the location of signature generation its first rule. Zoom Meeting SDK signatures are to be generated server-side only. The rule continues: "Never ship the SDK Secret to the browser/app." Under this guidance, neither a web page nor a client app should hold the SDK Secret or produce signatures itself.